The workshop "Tool, skill, or subagent? Decomposing an agent that outgrew its prompt," part of Code w/ Claude 2026 Tokyo, was designed to teach its decision framework through hands-on work. Participants were to inherit an inventory agent 402 lines long and decompose it live on Claude Managed Agents. After every change they were to run evals (evaluations of the agent) to see what flipped. The framework concerned whether a given piece of logic belongs in a tool, a skill, or a subagent.